During remote design critiques, Oskar's custom video page loses track of who is who whenever someone's connection drops or a headset is swapped. He wants to know how the app's state should be organized.

The Video SDK Web preflight runbook in the Zoom plugin for Claude gives three rules for event and state handling in a Zoom Video SDK Web app. Participant state should be keyed by user/session IDs. Subscribe and unsubscribe transitions should be reconciled for video, audio and share streams. Reconnect and device-change events should be treated as "first-class state transitions."

Applied to Oskar's page, a dropped connection maps to the reconnect rule and a swapped headset maps to the device-change rule. His state logic needs to handle both deliberately, and it should look up each participant by ID.